**Our ticket-sorting agent handles a couple dozen items and then exits. A colleague wants to bolt on context editing "just in case." Is there any evidence for or against that on short jobs?**

The evidence from Anthropic's short run points against it. On a 20-issue triage job on Claude Sonnet 5 (August 19, 2026), the setup with only prompt caching and input trimming (image resizing and tool search) cost $0.42 USD a run. Adding context editing, which clears tokens from the prompt once it passes a threshold, cost 73% more. Compaction ran just once, near the end of each run, and cost 7% less, which fell under the 10% bar and counted as no change. The prune rewrote nothing, since no search result exceeded its 2,000-character threshold. None of the three paid off there.